Last week's totals at a drone-mapping firm refuse to stay put: rerunning the same date range now returns more session deletions than it did on Friday. The developer suspects a bug in his export job.

The job is fine. In the Compliance API Activity Feed, `ccr_session_deleted` records that a session in the cloud was deleted, and it can arrive hours or days after the Compliance API or the organization's retention policy deletes that session's chat. Its `created_at` is the moment of deletion, so a late record lands in a window already read. Query older windows again and drop duplicates by `id`:

```bash
curl --fail-with-body -sS -G \
  "https://api.anthropic.com/v1/compliance/activities" \
  --data-urlencode "activity_types[]=ccr_session_deleted" \
  --data-urlencode "created_at.gte=2026-04-01T00:00:00Z" \
  -H "x-api-key: $ANTHROPIC_COMPLIANCE_ACCESS_KEY" \
  -H "anthropic-version: 2026-10-21"
```

Sessions removed because a user deleted a scheduled task get no such activity.